Agent Skills was published by Anthropic as an open standard for cross-platform portability. Anthropic noted this in an update dated December 18, 2025, placed at the top of its article "Extending Claude's capabilities with skills and MCP servers." In that article, skills are described as what teaches Claude to use third-party tools well, while the Model Context Protocol (MCP) is what connects Claude to those tools.